For a week, the developer of a sailing-forecast app has been cutting words from the prompt that goes to Claude Opus 5.5, and the bill has barely moved. Each reply still runs to five paragraphs, although skippers want wind, swell and a go or no-go.

The expensive text is on the reply side. Output tokens, the ones Claude writes, cost five times as much as input tokens, the ones sent to it, on Claude Haiku 5.5, Claude Sonnet 5.5, Claude Opus 5.5, Claude Fable 5.2 and Claude Fable 5.1. On those models, removing 100 tokens from a reply saves as much as removing 500 from the prompt.

The fix is to ask for a shorter answer in the prompt itself, for example: "Reply in three lines: wind, swell, recommendation."